**Our scrubber runs on past turns and thinking keeps getting invalidated**

*We've got a background job that masks secrets in stored conversations after each exchange with the Claude API. It works, but we keep hitting preserved-thinking mismatches. Should we disable masking?*

Keep the masking and move it earlier. Preserved thinking checks that the conversation before a replayed `thinking` block is unchanged, and masking a turn that was already sent changes it. A harness that redacts routinely should do so before the first send, so the text Claude receives is already the text you store and replay.

If a secret still gets through, removing it afterward is correct and shouldn't be reverted. Delete it everywhere it appears, along with every `thinking` and `redacted_thinking` block after its first appearance, or all of them if it was in `system` or `tools`.